The orchestrator strategy, in which a frontier Claude model delegates subtasks to lower-cost workers, loses on two kinds of work: a single dependent chain, and work that fits in one context without a long cost tail. For those shapes, Anthropic found that the orchestrator's own model, running alone at lower effort, came out ahead in every case measured on earlier models. The cases were the harder BrowseComp set and DeepWideSearch. Independent external work reports the same pattern.